A teammate at a meal-kit company tightened the URL prefix on which Claude in Slack receives the login for the recipe service. The developer on call lines up the before and after log records and can't see the new prefix in either.

In Claude Tag, that login is a Bundle credential, and a change to its `path_prefixes` alone records only `ccr_agent_proxy_rule_updated` in the Activity Feed. The event holds no path prefix text, so a comparison with the previous event can't reveal the edit. Reading the credential is how the developer gets the current text of its paths.

Read-only credentials are the exception: their paths appear only in claude.ai, so for one of those the developer has to look there. The Claude Tag API is in beta and available only to Claude Enterprise organizations.